Ceviche MCP is the connection that gives Claude read-only access to a team's books in Ceviche, the finance operations platform for venture funds and fund administrators. According to Ceviche's listing in the Claude marketplace, this lets a CFO or finance lead ask questions in plain language and receive answers that carry exact numbers and links back to the records.